**I assume the people presenting Anthropic's executive briefings are all Anthropic staff. Correct?**

No, outside guests take part too. The speakers in "Claude in Production: Executive Briefings," Anthropic's webinar series on running Claude safely at enterprise scale, come from three groups. Anthropic's security and product leaders are one, and Anthropic's researchers are another. The third group is guests from Anthropic's customers and partners, so not every voice comes from inside the company. Anthropic describes the lineup as "the people who do the work."